A product manager at an online fitness studio wants attendance tracked automatically for classes held on Zoom. She asks her developer which notifications tell them when a class begins, who comes and goes, and when the schedule changes.

The webhook server example in the partner-built Zoom plugin lists seven common meeting events:

| Event | Description |
|---|---|
| `meeting.created` | Meeting created |
| `meeting.updated` | Meeting details changed |
| `meeting.deleted` | Meeting deleted |
| `meeting.started` | Meeting begins |
| `meeting.ended` | Meeting ends |
| `meeting.participant_joined` | Participant joins |
| `meeting.participant_left` | Participant leaves |

For attendance, the developer would handle `meeting.participant_joined` and `meeting.participant_left`, with `meeting.started` and `meeting.ended` marking the bounds of the class. Schedule changes arrive as `meeting.created`, `meeting.updated` and `meeting.deleted`. The example's server reads the name from the `event` field of the request body. These are common events, and the plugin's webhooks skill holds the complete catalog.